A student's notebook worked perfectly on Monday. On Tuesday she ran it again from the top, unchanged, and the upload step failed. The notebook creates custom skills (folders of instructions for Claude) with the Anthropic Python SDK:

```python
from anthropic.lib import files_from_dir

skill = client.skills.create(
    display_name="Financial Ratio Analyzer",
    files=files_from_dir(skill_path)
)
```

A likely cause is Monday's leftover. The Claude Cookbook custom Skills tutorial (published October 15, 2025) warns that two skills cannot share a display title, the readable name set through `display_name`. Skills from an earlier session may still be in the workspace, so repeating the creation code collides with them. She can check with `client.skills.list(source="custom")`. If the title is there, she can delete the old skill along with all its versions, pick another title, or add a new version to the existing skill.